Header setup is short when counting a Message's tokens for Claude through the Google managed Google Cloud endpoint, `count-tokens:rawPredict`, in the beta Token Count API. The API version and the model ID both live in the JSON payload, so the curl call sends one header that describes the payload format and one that authenticates:

```bash
curl https://aiplatform.googleapis.com/v1/projects/$ANTHROPIC_VERTEX_PROJECT_ID/locations/global/publishers/anthropic/models/count-tokens:rawPredict \
    -H 'Content-Type: application/json' \
    -H "Authorization: Bearer $(gcloud auth application-default print-access-token)" \
    -d '{"anthropic_version": "2026-10-21", "model": "claude-opus-5-5", "messages": [{"content": "Hello, world", "role": "user"}]}'
```

Those two are `Content-Type: application/json` and `Authorization: Bearer`.